A security architect is asked how unfamiliar apps should prove who they are to her company's Model Context Protocol (MCP) server. Her whiteboard lists signed sign-up statements, manual sign-up, client certificates, or changing nothing.

SEP-991, the MCP proposal created 2025-07-07, weighed the same four and rejected each in favor of OAuth Client ID Metadata Documents, where the client's ID is an HTTPS URL serving JSON metadata:

- **Enhanced Dynamic Client Registration with software statements** is more complex and needs JWKS hosting and JWT signing.
- **Mandatory pre-registration** gives a poor developer and user experience in MCP's distributed ecosystem.
- **Mutual TLS** requires trusting a client certificate authority, which is impractical in an open ecosystem.
- **The status quo** continues the pain points of server implementers.

Only the mandatory form of pre-registration was rejected. Where client and server already have a relationship, pre-registration remains the optimal solution.